A roster agent that defines no search location in a multiagent Claude Managed Agents session uses the one set by the agent that called it, and the coordinator's if the caller has none either. Once the roster agent defines its own, that value is used alone, with nothing combined from the others. The cap on fetched text follows the same own, caller, coordinator order. This single-value fallback covers `user_location` on `web_search` and `max_content_tokens` on `web_fetch`, whereas allow-lists intersect and block-lists union.